**One approval pattern for a mixed Ruby and Go codebase**

*We have Claude agents in Ruby and Go, both on the SDK tool runner. An on-call engineer must okay `restart_server` first. Is there one pattern that fits both?*

Yes: put the check inside the tool's own run function. The tool runner (beta) is the SDK helper that executes your tools and returns their results to Claude. When the function is called, it asks for approval first. If the engineer says no, it skips the restart and returns a "user declined" result. This gate works in every SDK that has the runner, so Ruby and Go can share the design.

If you are free to restructure, note that the manual agentic loop, which you write yourself, remains the recommended way to build human-in-the-loop approval.